**I'm new to this. `claude plugin eval init` generated a bunch of folders for my Claude Code plugin. Am I allowed to edit them, and what actually counts as a "case"?**

Yes, edit them freely. The cases that `claude plugin eval init` writes are plain files, and you can open them, change them, and add more.

A case is one test: a directory under the plugin's eval directory (`evals/`) that contains a `prompt.md`, a `case.yaml`, or both. For example, `evals/first-case/` holding a `prompt.md` is a case named `first-case`. Each case also needs at least one grader, meaning a pass/fail check on what Claude produced, or it fails to load.

Writing and running these suites takes Claude Code v2.1.269 or later.